A Bedrock administrator may notice that a control, or the way data is retained, does not line up with Anthropic's written description. Such differences are possible during the beta of Enterprise Frontier Safeguards (EFS) on Amazon Bedrock. To learn how a given control or data retention actually works there, the administrator should direct the question to AWS.